**Stop reasons on the idle event that follows a stop**

`requires_action`, the stop's own reason, and `end_turn` are the values that a thread's idle event can carry after a stop in Claude Managed Agents (beta) with async tools:

* `requires_action` when a call waits on you.
* The stop's own reason, for example `budget_reached` or `retries_exhausted`, when no script is open.
* Possibly `end_turn` after a refusal, with no script open.

Without a message, that event comes once each script has ended or needs an answer, except for an error that comes as a thread starts to run again.